The developer of a meeting-notes app has three early adopters ready to connect their companies and pay for their own Claude usage before launch. She has been hunting through her backend configuration for somewhere to put their names.

For a Linked billing app (a beta feature of Claude Platform OAuth that bills requests to linked organizations), she names them as test users in the Claude Console, with the Admin role in her organization:

1. Open the app from the OAuth apps page.
2. On the **Settings** tab, find the **Test users** list under **Who can link**.
3. Type the email address of one person's Claude account and click **Add**, repeating for each of the three.
4. Click **Save changes**.

The address to ask for is the one on each person's Claude account. Until the app is live, only people on this list can link.